Lighting cues for a touring theater company are stored as XML, and the new control software expects YAML. The company's one developer has been pasting cues into a chat and retyping the answers into files.

Claude Platform's text editor tool removes the retyping because Claude works directly with the code base, viewing and editing files through commands that the application executes. Converting files between formats is one workflow it supports. Others include integration into an IDE or development tools, a code review system in which Claude makes improvements, a debugging assistant that diagnoses and fixes issues, and automated documentation. Explicit file paths help, as in this Python SDK request:

```python
import anthropic

client = anthropic.Anthropic()

response = client.messages.create(
    model="claude-opus-5-6",
    max_tokens=1024,
    tools=[
        {
            "type": "text_editor_20250728",
            "name": "str_replace_based_edit_tool",
        }
    ],
    messages=[
        {
            "role": "user",
            "content": "Convert cues/act1.xml to YAML and save it as cues/act1.yaml.",
        }
    ],
)
```